To give an agent an Anthropic-hosted container that can pull packages and reach its MCP servers while access stays deny-by-default otherwise, both opt-in flags must be turned on, since each defaults to `false`. No beta identifier has to be typed, as `managed-agents-2026-04-01` is supplied automatically by the SDK. For Claude Managed Agents (beta) in TypeScript, the template for such containers is an environment, made with `client.beta.environments.create`:

```ts
const env = await client.beta.environments.create({
  name: "my_env",
  config: {
    type: "cloud",
    networking: {
      type: "limited",
      allow_package_managers: true,
      allow_mcp_servers: true,
    },
  },
});
```